**Q: Three of us edit the same Claude agent setup and we keep losing track of which version is current. What workflow do you recommend?**

Treat agents and environments as files in your repository, and let the Anthropic CLI (`ant`) sync them to the Claude API. The layout uses an `agents/` directory, an `environments/` directory and a `claude-lock.json` file. After changing the files, run:

```sh
ant apply
```

You can run that command by hand or from CI, whichever suits your team. When you need to see what the API currently holds, inspect the resources from a terminal with `ant`. This approach fits because agents and environments are relatively static resources, changed about once per deploy or ad hoc.